**Human review and fewer identifiers in everyday Claude use**

A newsletter drafted with Claude gets checked by a person before it's sent beyond the nonprofit, and meeting notes are summarized without names if the summary has no use for them. Those two habits, review ahead of anything leaving the organization and omission of unneeded names and identifiers, apply to routine work in the organization's Claude Team or Enterprise account. Claude Academy's adaptable example AI use policy for nonprofits calls them the standing rules for encouraged work.